**Which Claude surfaces enforce blocked sensitivity labels?**

Two kinds. The block on Microsoft Purview sensitivity labels, a best-effort public beta announced November 18, 2026 for Claude Enterprise plans, works in the Microsoft 365 connector, and it works in the add-ins Claude for Word, Excel, PowerPoint, and Outlook. For the add-ins there is a condition: members must sign in with an account in the organization's Claude organization. Setups that run through a third-party platform have their own settings.